**Q: One of the product toggles in my Claude for Government setup wizard can't be clicked. Why?**

A disabled switch means that the product is not available. In the **Products** step of the Claude for Government organization setup wizard, where an organization owner chooses which Claude applications members can sign in to, an unavailable product still appears in the list. Its switch is disabled, and it carries a note to contact Anthropic. Follow that note if your team needs the product. The Products step is marked **Optional**, and product switches can be changed later from the Config page.